**Metadata-only traces from Claude Desktop on 3P**

Timing, tool names, durations, and token counts are all that a trace from Claude Desktop on third-party (3P) holds when no content categories are enabled. This configuration produces such traces, which are a beta feature:

```json
{
  "otlpEndpoint": "https://otel-collector.example.com:4318",
  "otlpTracesEnabled": true
}
```

Spans travel to the OpenTelemetry collector at `otlpEndpoint` over `otlpProtocol`, exactly as other signals do, with the same fallbacks from gRPC to HTTP. To put content on spans and span events, list categories in the key that also decides event content, `otlpContentCapture`.